**Honestly, I just want a Sonnet with thinking switched off. When is picking Claude Sonnet 5.5 over 5.6 justified?**

Only as the last of three options for speed. On Claude Sonnet 5.6, try `low` effort, then try prompting the model to think less. If neither is fast enough, use Claude Sonnet 5.5 with thinking off, or stay on it if you're already there.

Claude Sonnet 5.5 turns thinking off with `"between_tools"` instead of `"disabled"`, so code from a model such as Claude Sonnet 5 needs that edit. In Python:

```python
client.messages.create(
    model="claude-sonnet-5-5",
    max_tokens=4096,
    thinking={"type": "between_tools"},
    messages=[{"role": "user", "content": "..."}],
)
```

The same `thinking` value returns a 400 error on Claude Sonnet 5.6.